Claude Science, the set of research plugins and interactive viewers in Claude, delivers the results of an analysis in the chat as figures, tables, and other files. These results can be questioned or changed through comments. The user opens a figure or table, clicks the part in question, and writes a comment for Claude about it.